The Resend plugin for Claude includes five skills: `agent-email-inbox`, `email-best-practices`, `react-email`, `resend` and `resend-cli`. Each targets a different kind of email work. In order, they cover systems where email content triggers actions, email features and deliverability, HTML templates built from React components, the Resend email API, and operating the Resend platform from the terminal.